`pause_turn` needs no handling code when a Go program uses the Claude API's beta tool runner, `BetaToolRunner`. This stop reason means that a server-side tool hit its iteration limit and the request has to be re-sent to continue. The runner resumes the turn by itself. Only a hand-written loop has to test for the case, which it does with this comparison:

```go
resp.StopReason == anthropic.StopReasonPauseTurn
```